A communication-style addendum is prompt text that tells Claude Fable 5 how to write for the user. It mitigates a readability problem that can arise in extended or agentic conversations, meaning those with many tool calls and a large working context. There the model can produce dense arrow-chain shorthand, deep implementation detail, references to thinking that the user never saw, or overly technical phrasing.